**Q: I'm new to this. In Anthropic's browser demo for Claude, what actually drives the browser, and where does that code live?**

Playwright drives it. The Browser Automation Demo, found in the `browser-use-demo` folder of Anthropic's claude-quickstarts GitHub repository, shows how to build browser automation with Claude on top of Playwright. Every action that Claude can ask for, including navigate, click, type, scroll and form_input, is written as a method in a single file, `browser_use_demo/tools/browser.py`. Those methods call Playwright's async API. If you want to see how a particular action is carried out, open `browser.py` and look for the method that implements it. The demo's README says it is for learning and development purposes only and is not for production use.